Months after setup, a privacy manager's team has changed its stance on one contract term, and the drafts still reflect the old view. He wonders whether he is stuck with the answers given on day one.

The practice profile of Claude for Legal's `privacy-legal` plugin, kept at `~/.claude/plugins/config/claude-for-legal/privacy-legal/CLAUDE.md`, is not static and improves with use. Skills tell the user when an output relied on a default that should be tuned. The `policy-monitor` skill watches for drift between policy and practice and proposes updates. He has three ways to change the profile himself: re-run setup with `/privacy-legal:cold-start-interview`, edit the CLAUDE.md file directly, or tell a skill to record the new position.